A product manager at a fitness app company keeps a strict style guide for technical specs and is tired of rewriting AI drafts that ignore it. She looks for an engineer's firsthand account of a model that respects such rules.

Anthropic's November 12, 2026 article quoted John Ruelas, a staff software engineer at Ramp, on Claude Opus 5.5. He said: "It writes like a good colleague, and follows our writing rules." He added that a design spec "came out usable with very minimal edits," and that when Opus 5.5 rewrote one of Ramp's prompts, "I preferred its version to my own."

To get her own rules followed, she can use the article's tip on house style: paste the brand or writing guidelines into the request and ask Claude to match them.